**Blocking Claude Code sessions that bypass the gateway**

Routing `/login` to a Claude apps gateway is one step; refusing sessions that aren't on that gateway is another. On Claude Code v2.1.285 or later, an administrator can reject every session except those on the gateway that `forceLoginGatewayUrl` names. The setting for this is `allowedProviders`, added next to the login keys in `managed-settings.json`:

```json
"allowedProviders": ["gateway"]
```

When distributing the file, exclude this key from the gateway host, where its presence stops `claude gateway` from running. The list also applies to Cowork and Code tab sessions in Claude Desktop.